**Q: Someone has the host key for a Zoom meeting running in our Client View embed. There's an SDK call to become host with that key, isn't there?**

There is. In the Zoom Meeting SDK Web Client View, `ZoomMtg.claimHostWithHostKey` claims the host role with the key passed as `hostKey`, written as a string in the example from the Zoom plugin for Claude. Taking the host role back is a separate call, `ZoomMtg.reclaimHost({})`, which carries no key. To follow host claim status, listen for the `onClaimStatus` event with `ZoomMtg.inMeetingServiceListener`.

```javascript
// Claim host with host key
ZoomMtg.claimHostWithHostKey({ hostKey: '123456' });

// Reclaim host
ZoomMtg.reclaimHost({});
```